**Which role handles which employment workflow**

High-risk terminations and RIFs (reductions in force) escalate to the general counsel, or GC. Hiring review, questions about the handbook and first-line wage/hour Q&A are the primary workflows of HR business partners, while termination review, the drafting of policies and wage/hour analysis belong to employment counsel. That mapping of roles to workflows is how Anthropic describes the audience for its Employment Counsel Plugin, `employment-legal`, in the GitHub repository anthropics/claude-for-legal.